A city transit authority's rider help line must handle about 10,000,000 input tokens per minute during a snowstorm. Its Claude API limit is 2,000,000 input tokens per minute (ITPM), and the project lead assumes the target is five times out of reach.

Most of each request is the same route and fare guide, which suits prompt caching. Tokens read from the cache don't count toward the default ITPM limit. With an 80 percent cache hit rate, meaning four of every five input tokens come from the cache, a 2,000,000 ITPM limit can effectively process 10,000,000 total input tokens per minute: 2M uncached plus 8M cached.

The budget still has to include those 8M tokens. They are billed at the cache read rate, which is a fraction of the base input price and differs by model.